**Q: Our identity provider pushed a group into Claude Enterprise with an ugly name. I assume I can just rename it through the Claude API like any other group?**

No, not that group. The Claude API's beta Organization endpoints do include a rename call, Update RBAC Group, which updates the name of an RBAC (role-based access control) Group:

```
POST /v1/organizations/rbac_groups/{rbac_group_id}
```

Groups provisioned by an identity provider, however, cannot be modified via the API. Those groups have the source type `"scim"`, and yours is one of them. Groups created through the API with `POST /v1/organizations/rbac_groups` have a different source type, `"direct"`. The restriction on Update RBAC Group is stated for `"scim"` groups.